# Design Note: Fan-Out Code Audit with Claude Opus 5.5 and Claude Sonnet 5.5

**Problem.** A Python codebase larger than one context window needs a defect search on Claude Managed Agents. This design follows Anthropic's internal defect-search benchmark, which hid 130 defects in roughly 22 million tokens divided into 201 parts.

**Proposed structure.** Use multiagent orchestration, type `multiagent_20261001`, in which an orchestrator delegates to a subagent. As in the benchmark:

- Claude Opus 5.5 orchestrates at `high` effort.
- A single predefined agent on Claude Sonnet 5.5 serves as the subagent at its model's default effort, invoked once per part with at most 25 running together.
- Inline agents and dynamic workflows stay off.
- A last session, with no subagents, assembles the findings.

**Alternative considered: one model alone.** Here the model works through the parts one session each, receiving earlier findings every time, and finishes with the same assembly session. Opus 5.5 run this way reached mean F1 0.827 for $200 USD per run at `medium` and 0.850 for $236 at `high`. The proposed pairing reached 0.831 for $139. That is level with `medium` for 31% less, and 1.9 points (0.019 F1) short of `high` for 41% less.

**Alternative considered: Claude Haiku 5.5 subagents.** Under Opus 5.5 they brought a run down to $47, but F1 dropped to 0.677. A different orchestrator did not close the gap: Claude Fable 5.1 reached 0.687 for $88 and Claude Fable 5.2 reached 0.716 for $85. Haiku 5.5 alone scored 0.577 for $25.

**Cost accounting.** Estimate each session's list cost as tokens under prompt caching plus session runtime. Record which cache duration a run used, since writes at the 1-hour duration are priced above 5-minute writes.